**A case where buffered comments skip classification**

Inline comments that Claude Code Action has buffered do not always pass through its end-of-session check, the one that separates real review comments from test or probe comments. In one configuration they go onto the pull request unclassified. The action's solutions guide identifies it as running with a custom `ANTHROPIC_BASE_URL`. The comments affected are the ones held back because `confirmed: true` was left out of the call to `mcp__github_inline_comment__create_inline_comment`.